**Leaving `max_iterations` out of an outcome**

`max_iterations` is optional on `user.define_outcome`, the Claude Managed Agents (beta) event that defines an outcome for a session. An event without the field gets the default of 3 iterations. When a value is supplied, it can be no higher than 20. The event below omits the field and therefore uses 3.

```json
{
  "type": "user.define_outcome",
  "description": "Build a DCF model for Costco in .xlsx",
  "rubric": { "type": "file", "file_id": "file_01..." }
}
```